In a meal-planning assistant, Claude reasons about a household's preferences, calls a recipe search tool, and then the user types "make it vegetarian." The developer, running Claude Sonnet 4.6, wonders whether each typed follow-up discards the earlier reasoning and forces the conversation to be reprocessed.

On Claude Sonnet 4.6 it doesn't. Thinking blocks, the reasoning content in earlier assistant turns, are preserved by default even when the user adds something that isn't a tool result. They stay in context and remain part of the cached prefix, the opening portion of the prompt that Claude API prompt caching reuses, so the cache stays valid.

The same default holds for later Sonnet models, Claude Opus 4.5 and later Opus models, Claude Haiku 5.5, and every Claude Fable and Claude Mythos model. The assistant should pass earlier thinking blocks back unchanged and append the new user message after them.